"No red flags identified. Route for signature per standard process." Those two sentences are meant to be the entire Executive Summary when an NDA clears every check without a single flag, and Claude is directed to avoid a long report in that situation. The instruction is known as the Clean NDA rule, and it belongs to the nda-review skill in Anthropic's commercial-legal plugin.